**Case study: two nightly Message Batches and Claude API version `2026-10-21`**

A team calls the Claude API over plain HTTP and sets the `anthropic-version` header itself. Each night it creates two Message Batches. One labels support tickets with Claude Sonnet 4.6 and lowers `temperature` so that the output is more consistent. The other drafts summaries with a Claude 4.7 or later model and sends no sampling parameters.

The team first established that batches are in scope. The Messages API breaking changes of `2026-10-21` reach each request in a Message Batch created with that version, along with `POST /v1/messages` and token counting. One of those changes is that `temperature`, `top_p` and `top_k` cause a 400 error.

The summary job was simple. Requests on `2026-10-21` sample with the defaults of the three parameters, `temperature` 1.0 among them, which matches what `2023-06-01` does when the parameters are omitted. Claude 4.7 and later models accept only the defaults anyway, so their sampling is the same after the move. The team changed the header and tested the job.

The labeling job needed a decision. Claude Sonnet 4.6 accepts non-default sampling values, so the lowered `temperature` was having an effect on `2023-06-01`. On `2026-10-21` that effect is lost, and there is no substitute setting. Two paths were open:

| Option | API version | Sampling on Claude Sonnet 4.6 |
| --- | --- | --- |
| Stop sending `temperature` | `2026-10-21` | Defaults, including `temperature` 1.0 |
| Keep sending the lowered value | `2023-06-01` | The non-default value |

The team kept the labeling batch on `2023-06-01` while it tested whether the default sampling gave acceptable labels.